`ConnectionQuality` is the enum that every connection quality method in the Zoom Meeting SDK for Windows returns. It has seven values. The first marks an unknown connection status, and the other six run from very poor up to excellent. The Zoom plugin's service quality example, in Anthropic's knowledge-work-plugins repository, lists the declaration as follows:

```cpp
enum ConnectionQuality {
    Conn_Quality_Unknown,    // Unknown connection status
    Conn_Quality_Very_Bad,   // Very poor quality
    Conn_Quality_Bad,        // Poor quality
    Conn_Quality_Not_Good,   // Not good quality
    Conn_Quality_Normal,     // Normal quality
    Conn_Quality_Good,       // Good quality
    Conn_Quality_Excellent,  // Excellent quality
};
```